The Skills architecture on Claude Platform places every Agent Skill on a virtual machine as a directory. Skills run in a code execution environment, where Claude has three capabilities: filesystem access, bash commands and code execution. Claude works with a Skill's directory through the same bash commands that a person would use to navigate files on a computer. In the Messages API, a request that uses Skills includes the code execution tool, and the Skills run in that tool's container.